# Design note: the jobs of `forceLoginOrgUUID` in a Claude Desktop managed profile

`forceLoginOrgUUID` is a Claude Desktop key that holds an organization's ID. Administrators place it in a managed profile, meaning a macOS configuration profile, a Windows registry policy, or the Linux `/etc/claude-desktop/managed-settings.json` file. Around the Enterprise Admin Console it serves two different plans.

## Staying on the console behind a proxy

Some devices can't drop their profile after moving to the console. The console has no way to set the network proxy keys, so a device that needs a proxy keeps them in its profile. If the team wants `relaunchEnforcementHours` and `configRecheckIntervalMinutes` to stay under the console's control on such a device, the profile also needs `forceLoginOrgUUID`. The cost is a narrower sign-in: the device then accepts sign-in only to your organization.

## Leaving the console for standard Claude Desktop

The same key appears when devices move off the console to standard Claude Desktop. The administrator deploys a profile made of standard Claude Desktop keys and sets `forceLoginOrgUUID` to the ID of the organization that the users move to.

In this plan the key stays in the profile after the move. On Claude Desktop 2.37337.0 or later, a device without it goes back to the admin console's configuration the next time the app launches, with no question to the user. Fleets that return to MDM or bootstrap delivery have the same exposure, and they guard against it by keeping a key that restricts the deployment mode in the profile.